# Decision guide: continuing work across Claude Agent SDK sessions

Every interaction with the Claude Agent SDK either starts a session or continues one. The right continuity technique depends on what you want the next interaction to do and where it runs.

| Situation | Technique | Effect |
| :- | :- | :- |
| Pick up where an earlier run stopped | Resume the session | The full context of previous turns returns: files read, analysis performed, actions taken |
| Try another approach and keep the first one | Fork the session | A branch is created and the original is not modified |
| Make several calls from a Python program | Use `ClaudeSDKClient` | Session IDs are handled automatically across the calls |
| Resume on another stateless container or serverless host | Pass a `session_store` / `sessionStore` adapter | Transcripts are mirrored to your own backend, from which another host can resume |

**Where to find the ID.** Resuming later requires the session ID. The field common to both SDKs is `ResultMessage.session_id`, on the message that closes the loop. The init `SystemMessage`, yielded when the loop begins, also has it, but in a different place per language: TypeScript exposes a direct field, and Python nests the value inside `SystemMessage.data`.

**Resume or fork?** Suppose an agent has read an auth module and started refactoring it one way. Resuming suits a follow-up such as updating the tests, since the earlier reading and analysis are restored. Forking suits an experiment with a different design, since the first session stays as it was.

**A caveat about the store.** The adapter mirrors transcripts and does not remove local writes. The Claude Code subprocess continues to write to local disk first.